Carla asked Claude to tell her frontend conversation that an API field had been renamed. She switches over, finds that conversation still busy with a styling job, and wonders whether the note got lost.

It is being held. In the Code tab of Claude Desktop, when Claude messages another session that is mid-task, Claude Code holds the message, and the receiving Claude reads it once the current work finishes. The message shows there as a card labeled with the sending session's title and a link back, so Carla can tell where it came from. The receiving Claude can reply, and Claude Code delivers the reply back.

Delivery can fail: Claude can't deliver to an archived session. When a message doesn't go through, Claude tells her, so she isn't left guessing.